A first-year analyst built an entire valuation spreadsheet in one sitting, found an error at the end and could not tell where it started. The dcf-model skill, in the model-builder agent plugin of Anthropic's financial-services GitHub repository, lists five model-construction practices for building a discounted cash flow (DCF) model.

The first is to build incrementally, completing each section before moving to the next. The second is to test while building, entering sample numbers to verify formulas. Third, similar calculations should follow similar patterns, so the structure stays consistent. Fourth, complex formulas get comments, with notes added for unusual calculations. Finally, the model should have checks built in, meaning sum checks and balance checks where applicable. The first two speak to the analyst's problem, since formulas are tested as each section is built.